**Q: Getting 429s through the Claude apps gateway. How do I tell whether the user simply hit their spend limit?**

Look at the error details in the response body. In Claude Code 2.1.333 (November 30, 2026), the gateway added `error.details.error_code: spend_limit_reached` to the 429 that it returns when a user has reached their spend limit. The relevant part of the body is nested like this, with other fields omitted:

```json
{ "error": { "details": { "error_code": "spend_limit_reached" } } }
```

The HTTP status for this case is 429, and the added code names the cause. A client or script can read `error.details.error_code` and, when the value is `spend_limit_reached`, tell the person that their spend limit was reached.